**Is checking the system prompt enough when migrating?**

*For our move to Claude Fable 5.2 I've picked an effort level and skimmed the system prompt. The rest of the agent's files can stay as they are, right?*

They need reading too. Once effort is set, go through everything you carry over: system prompts, skills, agent files, memory files, notes and harness text. Remove or test whatever was designed for earlier models. In Anthropic's testing, some of those instructions and interventions raised cost, caused side effects or stopped having any effect on Claude Fable 5.2. Candidates include standing instructions to delegate, a token budget shown in the prompt, lines such as "answer directly without deliberating," hard style rules, and cautions whose reason no longer holds. Make the edits in new conversations only.